Clients of a tattoo studio send reference pictures to its consultation bot, which also draws on a stored aftercare PDF and a bookings dataset. The developer plans to try several Claude models and asks which stored items are certain to keep working after a switch.

With the Files API, a Messages request can point to a stored file by its `file_id` on any model that supports that file's type. The reference pictures are the settled case: images are supported on all current Claude models, so an `image` block holding a `file_id` carries over among them.

No such blanket statement covers the other two items. Which models accept PDFs is set out in the PDF documentation, and support for other file types used with the code execution tool, such as the bookings dataset, is listed in that tool's documentation. The developer checks both for each candidate model.